**Q: Bug report from my own code: Claude's call had `text: "ctrl+a"` and I typed those six characters into the field. Where did I go wrong?**

Check which member was called, because `text` has no single meaning in the browser use tool (`browser_toolset_20260801`). Its interpretation depends on the member:

- `type`: a literal string, entered at the current focus.
- `key`: the name of a key, a chord, or a sequence to press.
- `hold_key`: the key or chord to hold down.
- `javascript_exec`: JavaScript code to run in the page context. This member is disabled by default.

Typing those characters was correct only if the call was `type`. If it was `key`, your application should have pressed the Ctrl+A chord. Dispatch on the member name first, and interpret `text` afterward.